**Q: `allowManagedHooksOnly` is `true` in our Claude Code deployment. What still fires?**

Three groups of hooks keep running under that managed setting:

1. Hooks defined in managed settings, the configuration your organization deploys.
2. Hooks that the Agent SDK registers in process.
3. Hooks from plugins that managed settings force-enable through the `enabledPlugins` key.

Mods built into Claude Code also keep running, but user, project, and local hooks are blocked. The third group has an exception: in terminal sessions, Claude Code disables a plugin with a `command` source even when it is force-enabled, unless `disableCommandPluginSources` is explicitly set to `false`.